Chat history in Claude for PowerPoint is stored locally in the browser using IndexedDB. It is not synced across devices. Reinstalling the add-in does not remove it, and neither does switching between Claude add-ins. The user can clear it from Settings at any time, but clearing removes only the browser copy. The messages and attached files that Anthropic keeps are not deleted by that action.